Fourteen Claude models can answer messages in a Claude Managed Agents session while tool calls are still running, whether the session is on Claude Models on Google Cloud (Anthropic managed) or on the Claude API. By family, they are three Fable models (5.2, 5.1, 5), three Mythos models (5.2, 5.1, 5), four Opus models (5.6, 5.5, 5, 4.8), three Sonnet models (5.6, 5.5, 5), and Haiku 5.5. Both platforms use this same list for the beta feature named async tools.